# Design note: an inventory table for Managed Agents on Amazon Bedrock

This note describes a table that mirrors the output of List Agents (`GET /anthropic/v1/agents`) in Claude Managed Agents (beta) on Amazon Bedrock, with one row per agent.

**Primary key: `id`.** The `id` is the agent's unique identifier, for example `agent_011CZkYpogX7uDKUyvBTophP`. A validation rule should use the full pattern `^agent_(local_)?01[1-9A-HJ-NP-Za-km-z]{22}$`, so that identifiers with the optional `local_` segment are accepted too.

**Nullable column: `resource_arn`.** This Amazon Resource Name (ARN) never changes, which makes it tempting as a key, but it is null for any agent created without one. The column therefore allows null and holds 512 characters, the field's maximum length. It is labeled "agent ARN", because the value refers to the agent itself and not to an IAM role.

**Change detection: `version`.** In the list of agents this number is the current version. It starts at 1 and increments when an update changes the agent, so a sync job that finds a number higher than the stored one knows the agent was modified. The same field means something else in the list of an agent's versions, where every item shows a different version, and those items do not belong in a one-row-per-agent table.

**Two time columns.** `created_at` is the creation time of version 1 and stays the same across versions, so it is written once. `updated_at` is the time the displayed version was written, so it is refreshed whenever `version` moves.

**Model column.** A list returns only the `id` inside the `model` object, such as `us.anthropic.claude-sonnet-5-5`, so a single text column filled from `model.id` is sufficient.